**Keyboard tools make an approval callback mandatory**

A configuration error at construction is what you get when a beta computer toolset driver implements `type` or `key` and has no approval function. There are two ways out: turn those tools off through `configs`, or pass `confirm`. The callback learns which tool is requested from `context.member` in the Python SDK and `ctx.member` in TypeScript. This Python example, with your own `MyDesktop`, `display` and `ask_user()`, asks someone before each call. Only a throwaway machine is suitable until you've gone through the toolset's safety steps.

```python
with MyDesktop(
    display,
    confirm=lambda context: ask_user(f'Allow the "{context.member}" tool?'),
) as desktop:
    ...
```